**How fine-grained can error handling get with the Claude API SDKs? Ideally I'd treat a network blip differently from the API rejecting my request.**

You can separate those two cases and go finer still. The SDKs let you catch errors at four levels:

1. A specific error code, such as `enforced_spend_limit_reached` for the monthly spend cap.
2. An HTTP status, such as any 429.
3. A connection failure, where no response came back at all.
4. Any other error response.

A network blip belongs to the third level, while a rejected request belongs to one of the other three. In Python, example classes for the four levels are `anthropic.EnforcedSpendLimitReachedError`, `anthropic.RateLimitError`, `anthropic.APIConnectionError` and `anthropic.APIStatusError`. Upgrade before you write these handlers, because the patterns need the latest version of the SDK.